A cloud administrator at a university press buys Claude through Microsoft and tells her director that Microsoft alone runs the model behind the staff's desktop assistant. That summary leaves out a party.

She has set up Claude Desktop on third-party (3P) mode, where the app routes model inference through a configured provider, with Microsoft Foundry as that provider. The app sends conversation content only to the configured inference endpoint and stores it on the local device. Behind the endpoint, Anthropic operates the Claude models and handles conversation data as an independent processor for Microsoft. This is true under both Foundry hosting options, Hosted on Azure and Hosted on Anthropic, so changing the option doesn't remove Anthropic's role. Use of Claude through Microsoft Foundry is subject to Anthropic's data use terms, which she should add to her summary.